Leaving the research preview fullscreen renderer in Claude Code depends on how it was switched on. If an environment variable did it, unset `CLAUDE_CODE_NO_FLICKER`. Otherwise a slash command does the job, and it may pause first to ask why the user is switching. Answering is optional: `Esc` skips the question, while typing a reason and hitting `Enter` submits it, and the relaunch into the classic renderer follows regardless. The command is `/tui default`.